Three vendors have pitched a procurement lead, and each claims the best model for customer service. He wants to know how another company settled that argument with evidence. StubHub, the live event marketplace, ran A/B tests, meaning that it tried multiple AI models side by side and measured their performance on key metrics. It picked Claude on the results. Timothy Addison, Engineering Org Chief of Staff at StubHub, said in Anthropic's case study: "The decision to choose Claude was entirely data-driven. We tested multiple model providers side by side, and Claude consistently delivered the best results for case resolution rates and customer satisfaction scores." The two measures that Addison names, resolution rate and customer satisfaction, give the procurement lead a concrete pair to ask his own vendors about.